Expressing a trial participant's compliance as a percentage means dividing what was taken by what was due. When dosing is continuous, the days on which medication was taken are divided by the total days in the period and multiplied by 100%. In the general case, actual doses taken are divided by expected doses and multiplied by 100%. These two calculations, marked "if applicable", come from the guidance for protocol Section 6.5 in the clinical-trial-protocol skill, part of Anthropic's GitHub repository anthropics/healthcare.